# Knowledge Cutoffs in Claude Models

Every Claude model learns from training data, and that data ends at a particular point in time. The end point is called the model's knowledge cutoff. Anthropic is constantly updating Claude's data, but each model still has a cutoff of its own, so the question "how current is Claude?" has a different answer depending on which model is answering.

Consider two groups of models. Claude Opus 5.6 and Claude Sonnet 5.6 share a cutoff of October 2026. Claude Haiku 5.5, Claude Sonnet 5.5 and Claude Opus 5.5 share an earlier one, June 2026. Four months separate the groups, which means that the training data of Claude Sonnet 5.6 extends further forward than the training data of Claude Sonnet 5.5, and the same holds for Claude Opus 5.6 compared with Claude Opus 5.5.

The cutoff matters because a model may not be aware of events or information from after that date. Someone who asks Claude Opus 5.5 about something that happened in August 2026 is asking about a period beyond its June 2026 cutoff, and the model may not have accurate information to give. The same question put to Claude Opus 5.6 concerns a month before that model's October 2026 cutoff. Claude Opus 5.6 has the same limitation at a later date, since it may be unaware of what happened after October 2026.

A cutoff date describes only one property of a model. Readers who want more detailed information about Claude models can find it on the Models overview page in the Claude Docs.